**How Claude 101 ends**

Claude 101, the Claude Academy course on using Claude for everyday work, closes with two topics. The first is role-based use cases, in which learners apply Claude to tasks across common roles. The second is a tour of five products: Claude Code, Claude Tag, Claude Design, Claude for Microsoft 365, and Claude in Chrome.